Imagine a tool that records one finding per contract, used by agents in a review of 300 contracts. It should cause no harm if it is invoked a second time for the same contract. The reason lies in how Claude Managed Agents (beta) carries out agent-written workflows: one piece of work isn't limited to one session thread. Any tool available to agents in a workflow run should tolerate such a repeated call.